**I added an `autoMode` block to `.claude/settings.local.json` and nothing changed. It's my local file, so why is it ignored?**

Claude Code's auto mode classifier, which reviews tool calls in place of routine prompts, deliberately doesn't read `autoMode` from project settings. That covers both `.claude/settings.json` and `.claude/settings.local.json`. The reason is location: both files live in the repo directory, so if the classifier honored them, a checked-in repo or a build step could inject its own allow rules.

Move the block from `.claude/settings.local.json` to `~/.claude/settings.json`, which is the scope for one developer's personal trusted infrastructure. For settings that every developer should get, use managed settings.